**Claude Cookbook: "Transcribe an audio file with Deepgram & use Anthropic to prepare interview questions!"**

This Claude Cookbook notebook, published April 10, 2024, ends with a step that turns a transcript into interview preparation material. Earlier cells use Deepgram to transcribe an audio file and save the result as `transcript.json`. The last step reads the transcript text out of that JSON file, passes it to the model `claude-opus-5-5` through the Anthropic Python SDK, and prints the reply. When the cell succeeds, the output is a list of interview questions based on the original audio file.